# Decision Guide: Which Claude Interface Fits the Task?

Claude, Anthropic's AI assistant, is one intelligence offered through several interfaces. Each suits a different type of task.

| What you need | Interface |
|---|---|
| Conversation, writing help, research, analysis or creating files | Claude.ai and its mobile and desktop apps |
| Direct file edits, running commands, creating commits | Claude Code |
| Help inside Slack | Claude Tag |
| An interactive prototype of an interface | Claude Design |
| Help inside an open Excel, PowerPoint, Word or Outlook document | Claude for Microsoft 365 |

**Claude.ai** is the primary way most people interact with Claude. Use it to ask questions, brainstorm, and create or edit documents.

**Claude Code** is an agentic coding tool, which means that it acts directly: it edits files, runs commands and creates commits. It is designed for developers, but it can be used for all kinds of file manipulation on a desktop.

**Claude Tag** offers two entry points in Slack: the AI assistant header, available from any channel or conversation, and tagging Claude in a thread. When Slack is connected to Claude, Claude searches the workspace's channels, direct messages and shared files for context.

**Claude Design** starts from a description, a sketch or a screenshot and builds a prototype that you refine and hand off to your team. It works inside any conversation with Claude and has a dedicated space at claude.ai/design.

**Claude for Microsoft 365** appears as a sidebar in the four apps named in the table. You analyze, draft and edit in the document that is already open, and you can carry context from one app to the next.